Tracing a call made on Claude Platform on AWS takes one of two identifiers, depending on where you are looking. A search in CloudTrail needs the ID that CloudTrail indexes: the primary AWS request ID, in the `x-amzn-requestid` header, obtained through the SDK's raw-response accessor. A ticket filed with Anthropic support needs Anthropic's own ID, the secondary one, in the `request-id` header. Responses on this platform include both.